**The breakout rooms example in the Zoom plugin**

The breakout rooms example is a guide inside the partner-built Zoom plugin, which lives in Anthropic's knowledge-work-plugins repository on GitHub. It belongs to the Windows part of the plugin's meeting-sdk skill, at `partner-built/zoom-plugin/skills/meeting-sdk/windows/examples/breakout-rooms.md`. The guide shows how to manage breakout rooms in the Zoom Windows Meeting SDK, and its code samples are written in C++. It opens with the breakout room roles and then sets up a listener for role callbacks.